Felipe teaches evening classes and is checking Claude's work on a scanned enrollment form. In a close-up of one blank, the writing area starts 52 pixels from the left, yet the recorded position is 102. He suspects a mistake.

The difference is expected. In Approach B, the visual method for scanned PDFs in FORMS.md of the pdf skill (anthropics/skills repository), Claude measures fields in zoomed crops. Those measurements are relative to the crop, so they are converted back to full-image coordinates by adding the offset, the point where the crop started:

```
full_x = crop_x + crop_offset_x
full_y = crop_y + crop_offset_y
```

In the worked example in FORMS.md, the crop starts at (50, 120) and the entry box starts at (52, 18) within it:

```
entry_x0 = 52 + 50 = 102
entry_top = 18 + 120 = 138
```